# Migration guide: from a local `NOTION_API_KEY` to a Claude Managed Agents vault

A script that reads `NOTION_API_KEY` from its environment on a laptop can keep reading that variable in a Managed Agents sandbox. The key moves into a vault credential, and the variable holds an opaque placeholder that Anthropic replaces at egress. This approach is not supported with self-hosted sandboxes.

**1. Map the variable.** The variable name becomes `secret_name` and its value becomes `secret_value`, under `auth.type` `"environment_variable"`. `display_name` stays at the top level. `networking` and the optional `injection_location` go inside `auth`.

```json
{
  "display_name": "Notion API key for sandbox",
  "auth": {
    "type": "environment_variable",
    "secret_name": "NOTION_API_KEY",
    "secret_value": "ntn_your-secret-here",
    "networking": {
      "type": "limited",
      "allowed_hosts": ["api.notion.com"]
    },
    "injection_location": { "header": true, "body": false }
  }
}
```

With these settings, the real key is written only into headers of requests bound for `api.notion.com`.

**2. List the destinations.** This script talks to one known host, so `limited` fits. It is the strongly recommended choice because the key can never be sent to an unauthorized host. Reserve `{"type": "unrestricted"}` for jobs whose domains cannot be enumerated beforehand. The environment must allow the host too.

**3. Search for code that needs the real value.** On the laptop the script could inspect the key, but in the sandbox it cannot. A startup check on the key's format sees the placeholder and may fail before any request goes out, as happens with a CLI that requires an `sk-` prefix. Code that derives a request signature from a secret, such as AWS SigV4, signs with the placeholder, and the service rejects the request.